A `401` appears in the output and alarms a developer at a botanical garden, where staff ask Claude about the plant collection through a Claude Enterprise MCP tunnel. Is the link broken?

Read the `mcp-proxy` log within 2 minutes of a test tool call. On Docker Compose, from the deployment directory:

```bash
docker compose logs --since 2m mcp-proxy | grep "request completed"
```

On Helm:

```bash
kubectl -n mcp-tunnel logs -l app.kubernetes.io/component=gateway \
  -c mcp-proxy --prefix --tail=-1 --since=2m | grep "request completed"
```

Pick the line whose `request_host` is the connector's hostname. Its `status` is the MCP server's response. A `200` or `202` at the time of the request shows that the tunnel works. A `401` before sign-in is normal, so the developer's line is harmless if the member hadn't signed in yet. No line, or another status for the call, means finding where the request failed.